**Is there a short checklist for evaluating a new model against my team's own work?**

Anthropic's article "How to evaluate new models: four best practices from six teams" ends with one, drawn from Optiver, Rogo, Deloitte, Walleye Capital, Factory and Box:

- Start from the inputs and standards of the real work.
- Sweep every effort level, set a default, and revisit with each new model.
- Score more than the task pass rate, including latency, cost, and variance.
- Retire tasks and build harder ones as your eval nears saturation.

Effort level is the setting that determines how much a model reasons, checks and explores before answering. Saturation is the point at which models pass nearly everything an eval asks.